Customers of a bike shop's support chat paste long emails full of signature links and promotional links. The developer behind the chat wants Claude to read those messages without opening the addresses in them.

The web fetch tool in the Claude Messages API covers this with `url_sources.user_input`, which sets whether URLs in user messages can be fetched. The choice is binary: `{"type": "all"}` makes them fetchable and `{"type": "none"}` does not.

```json
{
  "type": "web_fetch_20260209",
  "name": "web_fetch",
  "url_sources": {
    "user_input": {"type": "none"}
  }
}
```

Its sibling fields, `client_tool_results` and `server_tool_results`, also accept `only` and `except` lists of tool names. `user_input` accepts neither list, so the developer cannot use it to admit some pasted links and skip others. Omitting `url_sources` entirely lets every source contribute, including user messages.